Each entry in `data`, the list of rows in a Usage and Cost Analytics API cost response, has four parts: `starting_at`, `ending_at`, `group` and `cost`. In a report by claude.ai project and project tag (beta, Claude Enterprise only), `group` includes the project ID and the tag value, while `cost` has `currency`, `amount`, `list_amount` and `requests`. This row shows only two of the `group` fields:

```json
{
  "starting_at": "2026-11-01T00:00:00Z",
  "ending_at": "2026-12-01T00:00:00Z",
  "group": {
    "claude_project_id": "claude_proj_01KGp4eZNug9ri4kE35RSppq",
    "tags": {"claude_project": {"cost_code": "CC-4410"}}
  },
  "cost": {
    "currency": "USD",
    "amount": "86400.000000",
    "list_amount": "96000.000000",
    "requests": 3120
  }
}
```